**Plain-text replies in Claude Code on macOS or Linux**

Bold markers and inline code backticks can be removed from Claude Code's on-screen replies with one `jq` command in a Bash script:

```bash
#!/bin/bash
jq '{hookSpecificOutput: {hookEventName: "MessageDisplay", displayContent: (.delta | gsub("\\*\\*"; "") | gsub("`"; ""))}}'
```

Text without markdown is left as it is. Put the script in the project as `.claude/hooks/plain-display.sh`, run `chmod +x` on it, and attach it in settings to the event that fires as assistant text streams, MessageDisplay:

```json
{
  "hooks": {
    "MessageDisplay": [
      {"hooks": [{"type": "command", "command": "${CLAUDE_PROJECT_DIR}/.claude/hooks/plain-display.sh", "args": []}]}
    ]
  }
}
```